An administrator investigating why Claude Desktop on third-party (3P) opens to the standard claude.ai sign-in screen, a sign that the configuration was not read, may be looking in a different place from where the settings were written. The mismatch runs in either direction. Settings can sit in the managed location while the local config file is being examined, or sit in the local config file while the managed location is being examined.